`Anthropic::Client.new` creates a client in the Anthropic SDK for Ruby. The client is the object through which a Ruby application calls the Claude API, for example with `messages.create`. The constructor accepts an `api_key` keyword argument, shown here reading the key from the `ANTHROPIC_API_KEY` environment variable, which is also the default when the argument is left out:

```ruby
require "bundler/setup"
require "anthropic"

anthropic = Anthropic::Client.new(
  api_key: ENV["ANTHROPIC_API_KEY"]
)
```